Python code written around a non-streaming Claude `Message` can move to streaming and still receive the same kind of object. This helps when the output is large, as with `max_tokens=128000`, and no event handling is wanted. Open the stream in a `with` block and let the Anthropic Python SDK read it to the end:

```python
client = anthropic.Anthropic()

with client.messages.stream(
    model="claude-sonnet-5",
    max_tokens=128000,
    messages=[{"role": "user", "content": "Draft a full user manual."}],
) as stream:
    message = stream.get_final_message()

text = next(block.text for block in message.content if block.type == "text")
```

The call that delivers the finished `Message` is `stream.get_final_message()`.